**If one rule backs most of my privilege argument, citing just that rule should be fine for the privilege-log-review skill, shouldn't it?**

No. The privilege-log-review skill in Anthropic's claude-for-legal litigation-legal plugin requires a pinpoint cite, the reference to a specific passage, to support the whole proposition. Its example is "the log must describe each document and withhold only materials prepared in anticipation of litigation": a single rule or case cited for that has to cover every element. Where it covers only one, the cite gets split or the proposition gets narrowed. The skill's reasoning is practical. A cite that backs only part of a privilege position gets the position rejected once opposing counsel reads it and points out that it doesn't reach the contested element.